Nine categories are available for classifying a new matter in Anthropic's ip-legal plugin (claude-for-legal repository). Two concern trademarks: trademark clearance and trademark enforcement. Two concern patents: patent FTO, meaning freedom to operate, and patent infringement. The remaining five are DMCA, IP clause review, OSS compliance, portfolio maintenance, and other. Together they form the matter type choices in the intake interview of the plugin's matter-workspace skill.